A single user message, a list of tool definitions, a limit of 4096 tokens and the model `claude-haiku-5-5` are all that the Claude Cookbook's recipe on extracting structured JSON with tool use (April 3, 2024) sends to score sentiment or classify text. In the Python code, `query` holds the prompt, `tools` holds the custom tool, and `MODEL_NAME = "claude-haiku-5-5"` picks the model. The method that takes these values is `client.messages.create`, called on a client built with `Anthropic()`.

```python
response = client.messages.create(
    model=MODEL_NAME,
    max_tokens=4096,
    tools=tools,
    messages=[{"role": "user", "content": query}],
)
```